"Bidding closes in 12 minutes," an online auction assistant tells Claude before one reply. Its history builder regenerates each old countdown from the clock, so on later requests the same entry reads "9 minutes," then "4 minutes," and requests have begun failing with 400 errors.

The countdown is a turn-scoped system message (`clear_at: "next_user_message"`, a Messages API beta enabled by `mid-conversation-system-clear-at-2026-08-21`). After the next user message it is cleared and renders nothing, yet it remains part of the history. On models with preserved thinking, rewriting it from current state, removing it, or altering when it clears causes every later thinking block to fail the prefix check, and the request can get a 400.

The app should store each countdown exactly as first sent and resend it unchanged. A new figure goes in a new message after the latest user turn:

```json
{ "role": "system", "clear_at": "next_user_message", "content": "Bidding closes in 4 minutes." }
```